To ask Claude a follow-up question through the API, an application resends all the earlier messages and appends two more. It copies the previous response's `content` array, without edits, into an `assistant` message, then adds the new `user` message. If tool use is in progress, any `tool_use` and `thinking` blocks have to go back in their original form. The whole history is needed each time because the Messages API is stateless by default.